Whenever Claude Code changes his web app, Arjun starts the local server in a second terminal, opens a browser tab, clicks through the pages and reports what broke. He would like Claude to handle that round trip.

The Claude Desktop app bundles this ability: it can automatically start and test web servers in a built-in browser. That gives Claude a way to verify its own web work, so it can iterate without waiting for Arjun's reports. Using the Desktop app directly is one route.

His teammate prefers to stay in VS Code, and another works only in the terminal. Both can set up something similar for Claude Code in the CLI or VS Code by using the Claude Code Chrome extension, which is available for Chrome or Edge at code.claude.com/docs/en/chrome.